Lazy AI, which lets users build web applications through conversational prompts, reached a 73% success rate for first-attempt feature implementation after integrating Claude 3.5 Sonnet into its platform. That figure comes from Anthropic's case study of the company, which says the rate allowed ideas to be realized faster and with fewer iterations.